**Defining a one-input lookup for Claude**

An agent reviewing a report may need the full text of a particular building code section. To let Claude request it through the Claude API, write a JSON tool definition that takes one mandatory string: declare the field under `properties`, give it its own `description`, and list it in `required`. The top level carries the tool's name, a description of what it does, and the `input_schema`. The finished definition is named `lookup_building_code`:

```json
{"name": "lookup_building_code",
 "description": "Look up a specific building code section by its identifier. Returns the full text of that code section.",
 "input_schema": {
   "type": "object",
   "properties": {"section": {"type": "string", "description": "The building code section to look up"}},
   "required": ["section"]}}
```